# Practice cases: can this Claude plan payment be refunded?

**Case 1.** A subscriber assumes that any payment for a paid Claude plan can be returned on request.
*Answer:* The assumption is wrong. All payments are non-refundable except where Anthropic's Consumer Terms of Service expressly provide for a refund or the law requires one.

**Case 2.** A customer in the United Kingdom bought a Claude plan ten days ago and has used it since.
*Answer:* Customers in the UK and the European Economic Area may receive a refund within 14 days of purchase, and this one is inside that window. The refund is prorated according to use, and the option may be available in Settings.

**Case 3.** A customer who can log in has a payment that the Terms of Service define as refundable, and wants to know where to ask.
*Answer:* The route is the support messenger. After logging in, the customer clicks their initials or name in the lower left corner and selects "Get help." In the messenger, they click "Send us a message," then "Accept," then "Claude Refund Request." They choose a reason and follow the eligibility prompts. If eligible, they continue there to cancel and refund the plan.

**Case 4.** A customer disputed a Claude charge with the bank yesterday and asks the Claude Support team for a refund today.
*Answer:* Support can't process it while the dispute is pending, since disputed funds are pulled back immediately. The customer either continues with the bank until the dispute is resolved or withdraws it so the refund can be processed.